The `expression` in a scheduled deployment's `schedule` (Claude Managed Agents, beta) is standard POSIX cron and determines when the agent's sessions are started. Its five fields run in this order: `minute hour day-of-month month day-of-week`. In `"0 20 * * 5"`, the minute is 0, the hour is 20 and the day of the week is 5. The Claude Console can generate these expressions and validate them.